**Q: How do I open a connection, send something, and close it by hand with the Python client?**

`ClaudeSDKClient`, the Python Agent SDK class for multi-turn conversations, has three async methods for that. `connect(prompt)` establishes the connection to Claude and can optionally take a first prompt or a message stream. `query(prompt, session_id="default")` submits a new request in streaming mode, where `prompt` is either a string or an async iterable of dicts. `disconnect()` ends the connection.

```python
import asyncio
from claude_agent_sdk import ClaudeSDKClient


async def main():
    client = ClaudeSDKClient()
    await client.connect()
    await client.query("Hello Claude")
    async for message in client.receive_response():
        print(message)
    await client.disconnect()


asyncio.run(main())
```

Using `async with ClaudeSDKClient() as client:` manages the connection automatically instead.